Faced with a long list of setting groups, Aiko does not know where to begin. She administers desktops for a publishing house, has the Claude Desktop configuration reference open on a second monitor, and keeps wondering how its headings relate to what she sees in the app.

The in-app configuration window, used to set up Claude Desktop for third-party inference, has a sidebar on the left that groups settings the same way the configuration reference does. A group she reads about in the reference is therefore grouped the same way in the sidebar. For the order of work, she fills in **Connection** first. After that she moves down through the sidebar, completing the sections that her deployment needs.